List Session Threads, Get Session Thread and Archive Session Thread are the operations for managing session threads in Claude Managed Agents on Amazon Bedrock. All three sit under a session's `/threads` path:

```
GET  /anthropic/v1/sessions/{session_id}/threads
GET  /anthropic/v1/sessions/{session_id}/threads/{thread_id}
POST /anthropic/v1/sessions/{session_id}/threads/{thread_id}/archive
```

The first lists the threads, the second retrieves one thread by `{thread_id}`, and the third archives it. Only archiving uses `POST`.